**Why is my uploaded Skill blocked in claude.ai, and who can unblock it?**

*Our Claude Enterprise org has Plugin security scanning on. I uploaded a Skill and can't use it, while a colleague's works but shows a caution notice. What's going on?*

With scanning enabled in claude.ai and Claude Cowork, usability follows the scan result. Your Skill is blocked if it failed the scan, and it is also blocked while the scan hasn't completed. Your colleague's case matches a pass with a warning: such a Skill remains usable, behind a caution notice.

If yours failed, two groups can allow some failed Skills: organization owners, and members whose custom role can manage **Libraries**. That option applies to some failed Skills, so an override is not guaranteed for yours.